Deciding whether Claude may remember context across chats happens at two levels on Team and Enterprise plans. Each member handles the personal choice and can check it under Settings > Your Claude, and no owner can enable memory on a particular user's behalf. That personal choice is available while memory is allowed for the organization as a whole, which is the default. Owners and Primary Owners change that organization-wide switch in Organization settings > Capabilities.